**Q: When the server denies a Managed Agents custom tool call, do I need to send back an error result so the agent doesn't get stuck?**

No. The server handles that itself. For a custom tool configured under `tools.custom` in the `anthropic_beta_agent` resource of the Anthropic Terraform provider, the permission decision is reported in `evaluated_permission` on the call's `agent.custom_tool_use` event. If the decision is deny, the client does not run the tool. The server closes the call with an error result on its own, and the agent continues.

Sending something anyway accomplishes nothing, because any result the client sends for that id has no effect. This differs from an allow decision, where the client runs the tool and sends `user.custom_tool_result`.